**Keeping computer use working after a move to Claude Fable 5.2**

A computer use agent that ran on Claude Fable 5 may get a 400 error as soon as it targets `claude-fable-5-2`. If it runs anywhere other than Amazon Bedrock and its `tools` list still contains `computer_20251124`, that entry is being rejected. Amazon Bedrock is the one exception to the error. Elsewhere, update the agent loop for the toolset and declare `computer_toolset_20260801` in place of the older tool.